An insurance company runs two token services, one for claims and one for billing. The security engineer connecting the second one to Claude reuses the issuer value that he entered for the first, assuming one company identifier covers both.

Claude Tag rejects it. The **Connect an authorization server** dialog under **Federated agent access** shows "That address is already a connected authorization server's audience. Enter this server's own issuer URL." An audience names the server that a token is for, and two connected servers can't share one, because a token minted for one would be valid at the other.

The message appears when the **Issuer URL** value is already another connected server's audience or token endpoint. When **Issuer URL** is empty, the token endpoint is the value compared. For the billing server, he should fill **Issuer URL** with the issuer identifier that server itself publishes.